**`UserPromptSubmitHookSpecificOutput` (Claude Agent SDK, Python)**

`UserPromptSubmitHookSpecificOutput` is the `TypedDict` that a hook callback for the `UserPromptSubmit` event returns under `hookSpecificOutput` in the `claude-agent-sdk` package. `hookEventName` must be `"UserPromptSubmit"`. The remaining three fields are optional: `additionalContext` and `sessionTitle` are strings, and `suppressOriginalPrompt` is a boolean.

```python
class UserPromptSubmitHookSpecificOutput(TypedDict):
    hookEventName: Literal["UserPromptSubmit"]
    additionalContext: NotRequired[str]
    sessionTitle: NotRequired[str]
    suppressOriginalPrompt: NotRequired[bool]
```